Automatic tool dispatch is one thing you give up when leaving the Claude Agent SDK. There, this Python function is invoked for you:

```python
from claude_agent_sdk import tool

@tool("get_weather", "Get the current weather for a city.", {"city": str})
async def get_weather(args: dict) -> dict:
    return {"content": [{"type": "text", "text": f"{args['city']}: 18°C, clear"}]}
```

Under Claude Managed Agents (beta), your own process still executes the logic, and your client does the wiring: it watches for `agent.custom_tool_use` and answers explicitly with `user.custom_tool_result`. The agent knows about the tool through a `{"type": "custom", ...}` entry. TypeScript functions defined with `tool()` migrate the same way.